**Avoiding double counting of advisor spend in Managed Agents**

Adding the cost of each advisor thread to the session total counts the same tokens twice. An advisor in the Claude Managed Agents beta is a more capable model that the working model can consult during a turn, and every consultation does raise the bill, because its tokens come on top of the primary thread's. The platform has already rolled them into the session figure, though. Per-thread costs show the advisor's share, while the number that includes everything is `list_cost` on the session-level `usage` aggregate.